**Briefing: where to look for current information on the Zoom API**

*Situation.* Zoom offers OpenAPI specifications so that developers can generate API clients and connect tooling. The rest-api skill of the partner-built Zoom plugin for Claude, found in anthropics/knowledge-work-plugins, has an OpenAPI reference that lists two official specifications, one for API v2 and one for API v1, and labels each of them deprecated.

*Gaps.* The plugin lists the APIs that the specifications leave out: Phone, Team Chat, Mail, Calendar, Rooms, Clips, Whiteboard, Contact Center and AI Companion, along with 20+ other modern APIs. An API's absence from the specification files is therefore no sign that Zoom lacks it.

*Documentation.* For the most up-to-date material, the plugin directs readers to Zoom's official pages. The REST API Reference is at https://developers.zoom.us/docs/api/rest/reference/zoom-api/methods/, and the API Changelog is at https://developers.zoom.us/changelog/.

*Exploration.* Zoom also supplies a Postman collection for trying the API interactively. Loading it takes three steps: opening Postman, clicking Import, and entering the URL https://www.postman.com/zoom-developer/zoom-developer-api.

*Client code.* Zoom Rivet, Zoom's official API client library, is described by the plugin as actively maintained, covering the full API and including TypeScript types. The plugin contrasts this with the specifications, which it lists as deprecated (2018), limited to about 103 endpoints, and dependent on code generation before they give any type safety.